Expected savings is the figure attached to a Claude API cost lever, such as prompt caching or batch processing, before any code has changed. It serves to order candidate levers and to decide which ones deserve testing. It has the status of a planning figure only. The result of a lever is whatever the validation measurements show afterward, when changes are applied one at a time and each is checked on the project's own workload, then kept or reverted.